**Decision guide: Cloudflare Workers or Express for a remote MCP server?**

Anthropic's mcp-server-dev plugin, in the GitHub repository anthropics/claude-plugins-official, contains a skill called `build-mcp-server` for designing MCP (Model Context Protocol) servers that work with Claude. Among its reference files are one on deploying to Cloudflare Workers and one, `remote-http-scaffold.md`, holding an Express scaffold. These questions help choose between them.

*Is the goal simply to get it live?* Start with Workers. The Workers reference describes itself as the "fastest path from zero to a live `https://` MCP URL", with a free tier, no credit card needed to start, and two commands to deploy.

*Must the server be portable across hosts?* Stick with Express. The Workers scaffold is Workers-native and uses a different runtime, so it is not a place to deploy the Express scaffold.

*Will choosing Workers change how tools are designed?* No. On Workers the server is built on `McpAgent`, Cloudflare's wrapper, which takes care of the streamable-HTTP transport, session routing and Durable Object plumbing. The developer's code touches only `this.server`, an instance of the SDK's ordinary `McpServer` class. The skill's guidance in `tool-design.md` and `server-capabilities.md` therefore carries over unchanged.

*Does the server need OAuth?* Workers has a ready option. Cloudflare ships `@cloudflare/workers-oauth-provider`, a drop-in package that handles the authorization server side: CIMD/DCR endpoints, token issuance and the consent UI. CIMD and DCR are auth flows covered in the skill's references, and `auth.md` gives the protocol details. The package wraps the `McpAgent` and puts a token check in front of `/mcp`. Cloudflare's template `cloudflare/ai/demos/remote-mcp-github-oauth` demonstrates the wiring.